Thousands of film synopses need shortening before a festival prints its program, and a bash loop on Compute Engine does the job. The script swaps its Google token for Claude API credentials once, at the top, and then works through the list for hours.

That single swap is not enough. Under Workload Identity Federation (WIF), the exchange at `POST /v1/oauth/token` returns a short-lived access token and an `expires_in` value in seconds. An Anthropic SDK given a token provider repeats the exchange automatically before expiry, but a shell script has to do it by itself.

Any script that outlasts `expires_in` should refresh on a timer and repeat the exchange. For the festival loop, that means noting `expires_in`, posting to `/v1/oauth/token` again on a schedule that stays within it, and using the new `access_token`. The Google identity token also expires, after roughly 1 hour, so the script fetches a fresh one from the metadata server.